**`python3` in a runner image**

`python3` is included in the minimal image for Claude Code self-hosted runners because of Claude Tag sessions, which people start from a channel. Anthropic's control plane supplies hooks to those sessions, and the hooks run `python3`. One of them is the hook that has Claude post its reply in Slack. Any runner image that serves Claude Tag sessions must therefore keep `python3` on `PATH`. Runners are the processes you deploy for a self-hosted environment, which Team and Enterprise plans have in public beta.